**A 200K context window and three other enterprise strengths, July 2024**

Integration with specialized applications came through tool use, sensitive information was covered by enterprise-grade security and data handling, input could be multimodal, and the context window held 200K tokens. Together these four points made up the case for using Claude in enterprise settings during the Claude 3 era. They were recorded in the evaluation set of the Claude Cookbook's retrieval augmented generation (RAG) guide of July 2, 2024 and reflect the models of that period.